The memory-management skill in Anthropic's productivity plugin (repository anthropics/knowledge-work-plugins) says its tiered lookup, which checks `CLAUDE.md` before the `memory/` directory, keeps `CLAUDE.md` lean at about 100 lines while supporting unlimited scale in `memory/`. Its format guidance for `CLAUDE.md`, the working-memory file, names a lower target: "Use tables for compactness. Target ~50-80 lines total."